**macOS Terminal and WezTerm: no OSC 133 turn jumping in Claude Code**

macOS Terminal and WezTerm are the two terminals where jumping between Claude Code turns with OSC 133 shell-integration markers doesn't work. The reasons differ. macOS Terminal doesn't act on the markers, and in WezTerm Claude Code doesn't emit them. In either terminal, search the scrollback for `you:`, the label that Claude Code's screen reader mode places at the start of each of your messages.